A data class that models one search hit from a streamed Claude Messages API response needs room for the page's `title`, its `url`, an `encrypted_content` string and a `page_age` value. The last field should accept `null`, which is what it held for a world-weather.info forecast page in Anthropic's example with Claude Opus 5.6. Hits are listed within the `web_search_tool_result` content block, and each is an object of type `web_search_result`.